**Upgrading the Anthropic Terraform provider. If `terraform plan` runs without errors, I'm safe, right?**

No, an error-free plan isn't enough. The provider release announced on December 15, 2026 includes breaking changes: some arguments and attributes are now objects. The two ways to get this wrong behave differently. Setting one of them as a string stops `terraform plan`, so you'll notice. Comparing one with a string raises no error, and it can make Terraform change, destroy, or create resources. Search your configuration for such comparisons and read the planned actions closely. The provider's changelog in the `anthropics/terraform-provider-anthropic` GitHub repository has the full list and the steps.